A subject of `server` and an issuer of `cma` in the metering headers of a self-hosted Claude Managed Agents server mean that the session was created with the server API key. For a creator who used single sign-on, the headers hold that creator's single sign-on subject and the `issuer_url` of their identity provider. To receive these values at your model gateway, add entries to `inference.headers` that use the sources `creator_subject` for the subject and `creator_issuer` for the issuer. The entry below has a sample header name:

```yaml
x-who: { from: creator_subject }
```